**Q: My prompt has Claude write a one-sentence description of a project's biggest risk. In my eval, exact matching fails good answers just because they're phrased differently from mine. What now?**

Send that field to an LLM judge, a second model that checks an answer and decides whether it is right. Claude Academy's Introduction to Evals course recommends a judge for answers where two different sentences can both be right, and describes the method as quick, flexible, and scalable. The judge works from a rubric, a written set of rules for what counts as correct and incorrect.

One condition comes with it: hand-grade a sample of answers before you trust the judge, much as a teacher grades a few essays before handing the rest to an assistant.